**`BatchCreateRequestParams` (Claude API Rust SDK)**

`BatchCreateRequestParams` holds the parameters of one request inside a batch sent to the Claude Message Batches API from Rust. Its builder sets the model, the messages and the `max_tokens` value. Batch requests take this type and do not take `MessageCreateParams`. The example builds parameters for `claude-opus-5-6` with one user message:

```rust
let params = BatchCreateRequestParams::builder()
    .model("claude-opus-5-6")
    .messages([MessageParam::user(prompt)])
    .max_tokens(16000)
    .build();
```